Retiring an old staging callback from a published OAuth app won't trigger a review by Anthropic, and moving entries up or down the list won't either. Under normal conditions you don't have to prove a domain first. Check the app's status before you edit, though, because an ongoing review adds a condition: the homepage must sit on a proven domain. This is how Sign in with Claude (beta) handles removing or reordering redirect URIs on a live app.